`Token exchange failed (HTTP 401)` is a single sign-on error in Claude Desktop on third-party (3P) with an LLM gateway. It usually means that the application in the identity provider is registered as a confidential (Web) client, which expects a client secret. Claude Desktop is a public PKCE client and sends no secret. The same problem can also show up as a browser page saying "Connected" while the app reports that the sign-in failed.